At an engineering consultancy, an administrator wants every employee's Claude-made slides and mockups to follow the firm's branding. One freelance-facing project lead also needs a client's look for a single engagement and asks whether she must wait for IT to set that up.

Both needs are covered in Claude Desktop on third-party (3P), where Design and Slides accept a design system, meaning a folder of a brand's colors, type, logos, and rules. Admins can share a design system with the organization as a plugin, so the administrator packages the firm's brand that way. Users can add their own design systems in Settings > Design systems, so the project lead does not have to wait: she adds the client's folder there herself.